Windsor.ai for CRM, a Claude marketplace plugin for customer relationship management (CRM) work, includes skills, slash commands and an agent. Its seven skills are `crm-get-started`, `crm-insights`, `crm-manage`, `gohighlevel`, `hubspot`, `pipedrive` and `salesforce`. The four slash commands, whose names begin with a slash, are `/duplicate-contacts`, `/new-leads`, `/pipeline-report` and `/weekly-crm-summary`. The single agent is `crm-analyst`.